**Comparing `resend` and `resend-cli` in the Resend plugin**

The Resend plugin, available in the Claude plugin marketplace, gives Claude agent skills for sending and receiving emails with Resend. Its scope spans email API integration, agent inbox, CLI, React Email components and deliverability best practices, and the Resend MCP server comes with it. Two of its skills have similar names and overlapping subjects. The `resend` skill is for working with the Resend email API, and `resend-cli` operates the Resend platform from the terminal.

| Topic | `resend` | `resend-cli` |
|---|---|---|
| Point of access | Resend email API | Terminal |
| Sending | Transactional emails, single or batch | Emails, including React Email `.tsx` templates via `--react-email` |
| Webhooks | Receiving inbound emails via webhooks | Managing webhooks |
| Templates | Managing email templates | Managing templates |
| Domains | Managing domains | Managing domains |
| Other listed tasks | Tracking delivery events | Managing contacts, broadcasts, API keys and logs |

Templates and domains are managed under both skills, so for those tasks the choice depends on whether the work happens through the API or at the command line.

React Email links `resend-cli` to a third skill. The `react-email` skill is used for building HTML email templates out of React components, for rendering emails to HTML, and for adding a visual email editor to an application with the React Email visual editor. A React Email template saved as a `.tsx` file is the kind of template that `resend-cli` sends through its `--react-email` flag.